A developer at an online furniture retailer has to put a number in a budget proposal. Their operations assistant sends 25 tool definitions with every request, covering inventory, orders and suppliers, and finance wants to know how much letting Claude run those tools from scripts could save.

The feature is programmatic tool calling on the Claude API: Claude writes code in a code execution container (tool version `code_execution_20260120` or later) that calls the tools and passes back only the final output. Across production API traffic, requests whose `tools` array holds 10 to 49 definitions typically save 20 to 40 percent of tokens once it is enabled. With 25 tools, the retailer's requests sit inside that range.

The proposal should present the figure as typical, because real savings vary with the shape of the workload.